**Do I define a "delegate" tool and open a stream per worker?**

*I was about to write a custom tool that spawns helpers and a dispatcher that merges their output. Is that what Claude Managed Agents expects?*

Skip both. In a multiagent session of Claude Managed Agents (beta), the coordinator agent is given delegation tools automatically and decides for itself when to use them, so there is no orchestration code to write. Once the agent has a `multiagent` block, your client still creates one session and reads one stream. In Python, for an existing `agent` and environment `env`:

```python
session = client.beta.sessions.create(
    agent=agent.id, environment_id=env.id, async_tools={"type": "enabled"},
    budget={"type": "limit", "max_list_cost": {"amount": "2500", "currency": "USD"}},
)
```

The budget amount is in cents, so `"2500"` caps the session at $25.00, workflow runs included.